The Calendar reference in the Zoom plugin (a partner-built Claude plugin in the GitHub repository anthropics/knowledge-work-plugins) records two addresses for the Zoom Calendar API. It gives the base URL as `https://api.zoom.us/v2`. It also names the canonical OpenAPI JSON, the machine-readable description of the Calendar endpoints, which is published at https://developers.zoom.us/api-hub/calendar/methods/endpoints.json.

```
Base URL:     https://api.zoom.us/v2
OpenAPI JSON: https://developers.zoom.us/api-hub/calendar/methods/endpoints.json
```